Release day at a bicycle manufacturer ends with someone uploading the warranty-claims add-on by hand. The developer wants the CI system to do that after tests pass, both for this add-on and for a brand-new one coming next sprint.

The Plugins API lets a Claude Enterprise organization publish plugins and new versions from its own pipelines. The endpoint depends on whether the plugin exists yet.

For the new add-on's first upload:

```http
POST /v1/organizations/plugins
```

For another version of the warranty-claims plugin, which already has an ID:

```http
POST /v1/organizations/plugins/{plugin_id}/versions
```

Both are `POST` calls, so the pipeline's Enterprise Admin API key uses the `write:plugins` scope. Uploading a version and choosing the version members are served are separate operations. A plugin pinned to an earlier version can have a newer one stored but not served, and `POST /v1/organizations/plugins/{plugin_id}` makes that choice.